# Worked example: two jobs in a JavaScript-to-TypeScript move with Claude Code

Priya maintains a JavaScript service. She has one intricate change to make in its build setup and then a whole `src/` directory to convert to TypeScript.

**The intricate change.** Complex tasks should begin in plan mode, so Priya presses **Shift+Tab** until Claude Code cycles into it. She spends her effort on the plan, because a good plan lets Claude one-shot the implementation, meaning complete it in a single pass.

Before accepting the plan she borrows a pattern from Anthropic's Claude Code team. The first Claude wrote the plan, so she spins up a second Claude and asks it to review the plan as a staff engineer. She refines the plan with that review, switches to auto-accept edits, and Claude executes.

**The bulk conversion.** For the directory she uses the command built for large migrations:

```
> /batch migrate src/ from JavaScript to TypeScript
```

`/batch` begins by interviewing her about the migration. Once it has her answers, it distributes the work among as many worktree agents as the job requires, a number that can reach dozens, hundreds or beyond. Each one operates in isolation, runs tests on its own changes and creates a PR independently of the rest.

**What the two jobs share.** In the build change, Priya wrote a step into the plan that runs her test suite. In the migration, the agents test their own work. Both are forms of verification, which means giving Claude a way to check its own output. The Claude Code team ranks verification as its single most impactful tip and as the practice to pick if you adopt only one.